**Attaching a crash report document to a failed result**

*Our build tool writes a crash report when it dies. I'd like Claude to read it, so I return it as a document block in the failed tool result. I know images are refused there, but documents are basically text, aren't they?*

Not for this check. In the Claude Messages API, a failed `tool_result`, meaning one with `status: "failed"` or `is_error: true`, can hold only blocks of type `text` in its `content`. A block of any other type, whether an image or something else, returns the 400 error ``all content must be type `text` if `is_error` is true``. Send only text: copy the useful lines of the crash report into a text block.